**Copy the project ARN unchanged when linking an EFS profile**

Keep the ARN that AWS returned for a customer's Amazon Bedrock project character for character, because the link to the customer's Enterprise Frontier Safeguards (EFS) user profile needs it in that exact form. With an Organization Admin's credential and the project's application token in `APPLICATION_TOKEN`, a platform confirms the link worked by seeing a `bewo_` ID come back. In the Anthropic Python SDK this beta call goes through `client.post`:

```python
import os
import anthropic

client = anthropic.Anthropic()
profile_id = "uprof_011CZkZCu8hGbp5mYRQgUmz9"
project_arn = "arn:aws:bedrock:us-east-1:123456789012:project/proj_abc123def456"

link = client.post(
    f"/v1/user_profiles/{profile_id}/providers/aws/bedrock_workspaces",
    cast_to=object,
    body={
        "workspace_arn": project_arn,
        "application_token": os.environ["APPLICATION_TOKEN"],
    },
    options={"headers": {"anthropic-beta": "user-profiles-bedrock-workspaces-2026-10-21"}},
)
print(link)
```